**Machine's down. Does Claude for Manufacturing decide what the fix is?**

No, the technician decides. With Claude for Manufacturing, the plugin Anthropic launched on November 12, 2026, a technician diagnosing a breakdown can have Claude read four kinds of material: the sensor exports, the repair notes, photos and the manual. Claude then ranks the likely causes. That ranking is for the technician to check, and the technician chooses the next steps. The aim, as Anthropic put it, is to let the technician focus on what to check first. The plugin doesn't operate equipment.